**How many requests in a batch succeeded or errored**

The number of requests in a Message Batch that succeeded, errored, expired, were canceled or are processing is reported per batch in an object named `request_counts`. In the example response for List Message Batches on the Claude API (`GET /v1/messages/batches`, in the beta API reference), it shows `succeeded` 50, `errored` 30, `expired` 10, `canceled` 10 and `processing` 100. The address for that batch's results, held in `results_url`, is `https://api.anthropic.com/v1/messages/batches/` followed by the batch ID and `/results`.